Suppose the other side of a deal supplies a contract in which a party name begins with an equals sign. A solo general counsel wonders what happens when that text is copied into a spreadsheet. The Excel Output Spec of the tabular-review skill, in Anthropic's corporate-legal plugin (repository anthropics/claude-for-legal), treats this as formula injection and requires neutralizing it before any cell is written in Excel, Sheets or CSV output.

Its reason is that counterparty-sourced text is attacker-controlled. The spec names contract quotes, party names, registered agent data and CLM exports as examples. A cell that starts with a character such as `=`, `+`, `-`, `@`, a tab or a newline will be interpreted as a formula or will break the row structure. The defense is to prefix such text with a single quote.